**Which URL fetches a tunnel certificate in the Admin API**

A contractor named Tobias is repairing a logistics firm's internal dashboard. One panel used to show the details of a certificate attached to an MCP tunnel, but a refactor mangled the URL template and nobody remembers the original.

That panel relied on Get Tunnel Certificate, a beta endpoint of the Claude Admin API that returns one certificate registered on a tunnel. Its method and path are:

```
GET /v1/organizations/tunnels/{tunnel_id}/certificates/{certificate_id}
```

The tunnel's ID follows `tunnels/`, and the certificate's ID follows `certificates/`. Restoring this path is reasonable because the dashboard is an existing integration, and those keep working with the `mcp-tunnels-2026-05-19` header and `org:manage_tunnels` scope during the migration window. Tobias should also tell the firm that the endpoint is deprecated: `/v1/tunnels` on the Claude API supersedes it, and it will be removed once the window ends.